Setup files accompany customer bucket setup for platforms that offer Enterprise Frontier Safeguards (EFS), and the platform can review them. They belong to the same area of work as finding buckets and reusing a linked workspace. The buckets in question are those for the platform's EFS customers, and a bucket may be held by the platform on a customer's behalf or by the customer itself. Customers with their own bucket should be asked to confirm that new objects keep arriving in it.